"MCP tunnel" is the name for the path that Claude takes to a private Model Context Protocol (MCP) server, meaning a server that runs inside your private network. With a tunnel in place, the server can be used from Claude Platform or from Claude Enterprise. Tunnels are available in Claude Enterprise and are in research preview on Claude Platform. A server that is already reachable from the internet should be connected directly, with no tunnel.